**Q: What goes at the top of Anthropic's warehouse skill file, and how does it say when the skill applies?**

Anthropic's data team published the skeleton of its main warehouse skill in June 2026, with internal specifics replaced by bracketed placeholders. It isn't meant to be copied verbatim. The file opens with frontmatter containing `name`, `version` and `description`:

```
---
name: [warehouse-skill]
version: [x.y.z]
description: "IF the user asks to query [the company]'s data warehouse for any
  [list of business domains] question — THEN invoke this skill. DO NOT invoke
  for [adjacent engineering tasks] or questions with no data-warehouse component."
---
```

The `description` follows an IF/THEN pattern: invoke the skill when the user asks to query the company's data warehouse about a listed business domain. It also sets exclusions with "DO NOT invoke," covering adjacent engineering tasks and questions with no data-warehouse component.